An insurance-claims tool needs its agent to look at three things in one job: a batch of scanned claim forms, the two code repositories that hold the pricing rules and the form parsers, and notes the agent kept from earlier claims. The developer wonders whether that needs three separate jobs.

It does not. In Claude Managed Agents, a session accepts attachments called resources, and they come in three kinds. Files can be attached up to a maximum of 999 file resources per session. GitHub repositories can be attached too, and more than one per session is supported, so both repositories fit. The notes belong in a memory store, a resource of `type: "memory_store"` that gives persistent cross-session memory, with at most 8 per session.

If a batch ever runs past 999 forms, it exceeds the per-session file limit and cannot be attached to one session as individual file resources.